**Q: Claude Opus 5.6 passes all our evals, and the prompts are tuned. Are we done, or is there a next move?**

There's one more move: efficiency. You've followed the capability-first approach, which starts with a highly capable model and optimizes afterward. Its first three steps are implementing with Claude Opus 5.6, optimizing prompts for that model, and evaluating whether performance meets requirements.

As you refine the workflow, the fourth step offers two things to try:

1. A lower effort level. Effort is a parameter that trades intelligence for speed and cost.
2. A more efficient Claude model.

Tuning effort often works better than switching models, which makes it a reasonable first experiment. Use the evals you already have to see whether either change still meets your requirements.